`stop_reason` is read differently in Claude Managed Agents than in the Messages API. With Managed Agents, the refusal marker sits one level down, in `stop_reason.type`. With the Messages API, a refusal by a safety classifier is a 200 response in which `stop_reason` itself is `"refusal"`. Managed Agents code should also test `stop_details.type`, because either field can be the only sign. The Python comparison below uses parsed JSON values:

```python
# Messages API
refused = stop_reason == "refusal"

# Claude Managed Agents
refused = stop_reason["type"] == "refusal" or (
    stop_details is not None and stop_details["type"] == "refusal"
)
```